The custodian-only group in the `/pre-meeting` skill of Anthropic's Claude for Financial Advisors plugin is always read when the custodian is connected. It lists the household's accounts by masked account number, registration type, account title and date opened. It covers scheduled money movement, meaning recurring and upcoming transfers with direction, amount, frequency, next date and status. It also takes open account alerts that need a reply or are marked urgent, but only those tied to one of the household's accounts. Firm-level and master-account items are left out even when urgent, and an alert that needs no reply and isn't urgent stays out of the prep doc.